**Claude API prompt cache never hits, though my prompt is the same every time**

*Chatty version: I've been staring at this all afternoon. My TypeScript app sends what looks like the identical system prompt on every call, no errors come back, and `cache_read_input_tokens` is always 0. What am I missing?*

Something in the prefix is changing between calls without your noticing. This is called a silent invalidator. Claude API prompt caching is a prefix match, so any byte that changes invalidates everything after it. `response.usage.cache_read_input_tokens` counts tokens served from cache, and a zero across repeated identical-looking requests is the symptom. Check for these culprits:

- `Date.now()` in the system prompt
- a UUID in the system prompt
- non-deterministic key ordering
- a tool set that varies between requests